Four pieces of work accumulate as a learner moves through "AI Fluency for Creative Work" on Claude Academy: an articulation, lens analyses, a decision memo and a role map that links AI touchpoints to the roles they occupy. In the last lesson, all four are brought together into one result. That result, the culminating artifact of the course, is the learner's personal AI use policy.